# Egress ownership and its consequences in Claude Managed Agents

Egress is the network traffic that leaves an agent's sandbox. In Claude Managed Agents (beta), the environment's `config.type` decides who controls it, and several other behaviors follow from that.

With `cloud`, Anthropic runs the container and is responsible for its lifecycle, its hardening and its networking. With `self_hosted`, all three pass to the developer. The container should then run as a non-root user, on a read-only root filesystem, with capabilities dropped. The sandbox can reach exactly what the developer's VPC or firewall permits.

Two tools sit outside that boundary. `web_search` and `web_fetch` execute on Anthropic's servers under either environment type, so a firewall rule around a self-hosted sandbox has no effect on them. They are governed in the agent's tool settings instead: each can be turned off, or limited with `allowed_domains` or `blocked_domains`.

Egress ownership also explains a gap in credential support. A vault `environment_variable` credential works by substitution: the real secret is swapped in as traffic passes through Anthropic-managed egress. A `cloud` environment has such a point, so the credential type is supported there. A `self_hosted` environment sends its traffic through the developer's own network, which leaves Anthropic nowhere to perform the swap, and these credentials are not yet supported. An agent in a self-hosted sandbox that must call an authenticated service has two alternatives: MCP credentials, or a host-side custom tool.

| Concern | `cloud` | `self_hosted` |
|---|---|---|
| Sandbox networking and hardening | Anthropic | Developer |
| Where `web_search` and `web_fetch` run | Anthropic's servers | Anthropic's servers |
| Vault `environment_variable` credentials | Supported | Not yet supported |